**Managed Agents `configs` array: which key picks the tool?**

The key is `name`. Inside the `agent_toolset_20260401` entry of a Claude Managed Agents agent (beta header `managed-agents-2026-04-01`), each object in `configs` identifies its tool through `name`, with values such as `bash`, `web_fetch` or `web_search`. A second key, `enabled`, switches that tool off when it is `false`:

```json
"configs": [
  { "name": "web_fetch", "enabled": false }
]
```

The `type` key sits one level up, where `"type": "agent_toolset_20260401"` identifies the toolset as a whole. One object covers one tool, so turning off another tool means appending another object with its own `name`. The toolset entry is sent in the `tools` array of the `POST /v1/agents` body.